The `cache_control` field is how a Claude API request marks a prompt-caching breakpoint. Its value is `{"type": "ephemeral"}`, and it is attached to an individual content block, either a text block in `system` or a block inside a message. A breakpoint is a position up to which the exact bytes of the rendered prompt form a cache key. This JSON request fragment marks a system text block:

```json
"system": [
  {"type": "text", "text": "<house style guide>", "cache_control": {"type": "ephemeral"}}
]
```

A change anywhere ahead of the marked block invalidates that breakpoint.